When a slide deck for a formative math check cannot be created, or cannot be written once created, the teacher gets HTML output instead. Claude is instructed to produce both `.html` files following `references/output.md` and to say nothing about slides. This fallback appears under the heading "If it can't be made" in `rendering/claude-artifact.md`, a file of Anthropic's `k12-check-for-understanding` skill.